An indie developer selling a pay-per-job code-modernization tool has to set a price before loosening the limit on how much the agent writes per turn. That limit is the output cap, and Anthropic recorded what raising it cost on about 130 internal repository tasks, one attempt per task.

| Model | 16,384-token cap | 64,000-token cap |
| --- | --- | --- |
| Claude Opus 5.5 | $3 USD per attempt | $4 USD per attempt |
| Claude Fable 5.1 | $8 USD per attempt | $13 USD per attempt |

The two rows are priced differently. Claude Opus 5.5 is at list prices from its recorded token counts, while Claude Fable 5.1 is priced as a customer is billed, with a 5-minute prompt cache. For Claude Opus 5.5 at its default `medium` effort, the extra dollar came with a solve rate of 75.6% instead of 57.6%, so the developer should price on cost per solved task.